Adding a file to a session and rotating a repository's token share one restriction in Claude Managed Agents (beta): both Claude API calls fail from a `limited` cloud sandbox with a key from any organization. The session's organization's key gets 400, and another organization's key gets 400 or 403. Neither error is marked "already fails". They reach sandboxes in stages from December 14, 2026, and either call should be moved out even if it still works.